When a Claude Console organization uses single sign-on (SSO), its current provisioning settings stay in effect, and that includes just-in-time provisioning if the organization has it. Such an organization cannot also let people find and join it by signing up with a matching business email address through the feature named organization discovery. The two don't run together: SSO must be turned off first, and only then can organization discovery be enabled.